**Q: I saw an MCP authorization request where the `client_id` was a web address. How does that work, and what are the rules if I want to do the same?**

That is a Client ID Metadata Document (CIMD), one of the client registration approaches in Model Context Protocol (MCP) authorization. The MCP client uses an HTTPS URL as its `client_id` and hosts a JSON document at that URL. When the authorization server receives an authorization request, it fetches the document and validates it.

The rules are:

- The URL must use `https`.
- The URL must contain a path, such as `/oauth/client-metadata.json`.
- The document must contain at least `client_id`, `client_name` and `redirect_uris`.
- The `client_id` inside the document must match the URL exactly.

This works with authorization servers that support CIMD, which they advertise with `"client_id_metadata_document_supported": true`.